Before an organization starts its first few AI pilots, it should take an honest look at where it stands. An accurate picture of current capabilities, paired with a clear view of the path ahead, is presented as the starting point for a transformation that succeeds. This advice comes from Anthropic's Enterprise AI Transformation Guide, in Chapter 06, which carries the title "Your AI transformation starts today."